Bota is a plugin listed on the Claude marketplace. It lets users search, read and play back their Bota recordings and transcripts in Claude. The plugin connects Claude to the recordings made with the user's Bota device, which cover meetings, calls and conversations held away from the desk.